The profile page of an Asana AI agent lists its name and purpose, the people who can use it, its administrators, instructions, skills, integrations, and permissions. Asana provides tools to make the agent's access intentional. Arnab Bose, Asana's Chief Product Officer, called Asana "a contained work surface" and said that access could be granted to a specific set of projects rather than everything, to a specific set of documents, or to a combination of documents and apps.